Creating a budgeted Claude Managed Agents (beta) session in Rust means importing from two module paths. To express an amount of money and its currency, pull `BetaMonetaryAmount` and `BetaCurrency` from `anthropic::types::beta`. For the request itself, the budget wrapper and the async tools setting, look one level deeper: `SessionCreateParams`, `BetaManagedAgentsBudget` and `BetaManagedAgentsSessionAsyncToolsParams` all live in `anthropic::types::beta::sessions`.

```rust
use anthropic::types::beta::{BetaCurrency, BetaMonetaryAmount};
use anthropic::types::beta::sessions::{
    BetaManagedAgentsBudget,
    BetaManagedAgentsSessionAsyncToolsParams,
    SessionCreateParams,
};
```